Logistics companies should be benchmarked on volume, cost per unit, on-time delivery percentage and capacity utilization, while retailers should be compared on same-store sales, inventory turns and sales per square foot. That is the recommendation of the competitive-analysis skill, part of the market-researcher plugin in Anthropic's anthropics/financial-services GitHub repository, which lists these as the key metrics for the two industries in the opening step of its workflow.